**I barely know the Bitsight API. Can Claude show me what's in it before I ask for anything specific?**

It can, through the discovery features of the Bitsight MCP server, which connects Claude to the Bitsight API. Discovery covers three things: listing the API groups, listing and searching the individual operations, and reading full OpenAPI schemas, the formal descriptions of the API's operations. A newcomer could begin by asking Claude which API groups exist, then search for operations related to alerts, and finally have Claude read the schema for the one that looks relevant.